`./agents/teardown.sh` is the first half of a reset for the road trip planner quickstart (anthropics/claude-quickstarts). It archives the Claude Managed Agents sessions, both agents, the vault with its credentials and the environment, then removes `claude-lock.json`. A session that is still running gets interrupted; teardown waits up to 20 seconds for it to go idle and archives it. Setup then provisions a fresh copy.

```bash
./agents/teardown.sh
./agents/setup.sh
```